`pluginConfigs` stores the answers you gave in a Claude Code plugin's configuration dialog, and it can go only in user settings (`~/.claude/settings.json`) or managed settings. `pluginSuggestionMarketplaces` chooses which marketplaces can surface plugin install suggestions in `/plugin`. Its scope is narrower, since it works only in managed settings, the ones an organization deploys. Project and local settings files are out of scope for both keys.